`entry.custom_id` on a Claude Message Batch result is the link back to the request that produced it. The result does not contain that original Messages API request, so retry code needs its own stored copy. A Python dictionary keyed by `custom_id` is enough, where `entry` is a result entry from the Anthropic SDK whose stop reason was `refusal`:

```python
prompts = {
    "ticket-1": "What does a firewall do?",
    "ticket-2": "How do I prevent buffer overflows in C?",
}
original_prompt = prompts[entry.custom_id]
```